**Q: Checking my understanding of the use-case-triage skill in claude-for-legal: if our proposal resembles something already in the registry but isn't identical, it still borrows that entry's classification, right?**

Yes, and it attaches a flag. In Anthropic's ai-governance-legal plugin, the use-case-triage skill calls this a near match: the proposed AI use case is similar to an entry in the team's use case registry but not identical. Claude is told to apply the registered classification and say so openly, using this wording: "This looks like [registered use case] — I'm applying that classification, but if the scope is meaningfully different, it may need its own assessment."

So you get the existing entry's answer, along with a warning that a meaningful difference in scope could call for a separate assessment.